**How can I prove in a Python script that my MCP pin took effect?**

Send the request twice through Claude's MCP connector (beta): once unpinned to capture the server's tool listing, once with that list pinned. This assumes `client`, `mcp_servers` (defining `example-mcp`) and `messages` exist.

```python
first = client.beta.messages.create(
    model="claude-opus-5-6",
    max_tokens=1024,
    betas=["mcp-client-2026-09-15"],
    mcp_servers=mcp_servers,
    tools=[{"type": "mcp_toolset", "mcp_server_name": "example-mcp"}],
    messages=messages,
)
listing = next(block for block in first.content if block.type == "mcp_tool_listing")

second = client.beta.messages.create(
    model="claude-opus-5-6",
    max_tokens=1024,
    betas=["mcp-client-2026-09-15"],
    mcp_servers=mcp_servers,
    tools=[
        {
            "type": "mcp_toolset",
            "mcp_server_name": "example-mcp",
            "tools": [
                {
                    "name": tool.name,
                    "description": tool.description,
                    "input_schema": tool.input_schema,
                }
                for tool in listing.tools
            ],
        },
    ],
    messages=messages,
)
print([block.type for block in second.content])
```

The printed types should lack `mcp_tool_listing`, because the API used your entries instead of asking the server.